**Q: A colleague told me Managed Agents can only handle PDFs on Anthropic's first-party API, and that on AWS or Google Cloud I'd be limited to plain Messages calls. True?**

That's not right. Claude's PDF support works through both the Messages API and Managed Agents, for all models, on each of these three platforms:

- Claude API
- Claude Platform on AWS
- Claude Models on Google Cloud (Anthropic managed)

Watch the exact offering name, because similar-sounding ones differ. Amazon Bedrock is separate from Claude Platform on AWS: it also supports PDFs through both APIs, though with base64 sources only. Claude Models on Google Cloud (Google managed) and Amazon Bedrock (bedrock-runtime) offer PDF support through the Messages API, again restricted to base64 sources.